The owner of a small online shop needs an access key from a large platform's settings pages, but the menus keep leading her in circles and she cannot describe in words where she is stuck. Kostiantyn Vlasenko, founder of the stress management app Respiro, handled this kind of problem with screenshots.

In Anthropic's May 1, 2026 profile, Vlasenko, who started Respiro for the Built With Opus 4.6 Claude Code Hackathon, named Claude's vision capabilities (reading images) as its most under-appreciated feature. "You send Claude a screenshot to analyze and it tells you what it sees. Then you use this to have Claude guide you through even the most complex UX," he explained, UX meaning the user interface experience. His example was creating an API token on Meta, where he was getting lost until Claude guided him through the interface.